**Allowed link URIs in a connector directory submission**

Allowed link URIs are link destinations that an author declares when submitting an MCP connector to Anthropic's directory. Declaring them is recommended if the server calls `ui/open-link`. A declared HTTPS origin opens without a confirmation prompt. A declared custom URI scheme also opens without a prompt, but only outside Claude Desktop. Other web links continue to prompt the user before opening.